**Four habits to unlearn when writing Claude tool loops in Go**

Each habit below looks reasonable but departs from the pattern for a manual loop on `client.Messages.New` in the Anthropic Go SDK. In the snippets, `resp` is a response and `messages` is the history.

**Treating a content block as its concrete type.** The elements of `resp.Content` are `ContentBlockUnion` values, and that type is a flattened struct. Ask for the variant before printing:

```go
if text, ok := block.AsAny().(anthropic.TextBlock); ok {
    fmt.Println(text.Text)
}
```

**Assuming that tool arguments arrive decoded.** On a tool call, `block.Input` is a `json.RawMessage` that nothing has parsed yet. Take the `anthropic.ToolUseBlock` variant, read its raw JSON with `variant.JSON.Input.Raw()`, and unmarshal that into your own struct.

**Sending one message per tool result.** When a response holds several calls, collect their `tool_result` blocks in a slice and return them all in one user turn. The variadic constructor accepts the spread slice:

```go
messages = append(messages, anthropic.NewUserMessage(toolResults...))
```

**Writing a "please continue" message after a pause.** The stop reason `anthropic.StopReasonPauseTurn` means that a server-side tool hit its iteration limit. Resuming takes no new user message. The paused assistant reply joins the history and the same history goes out again:

```go
messages = append(messages, resp.ToParam())
if resp.StopReason == anthropic.StopReasonPauseTurn {
    continue // production code also caps consecutive resumes
}
```

One extra duty comes with server-side tools: from the moment a response has a container, each subsequent request includes that container's ID.